# Decision guide: what each assertion pattern means in an Agent Skill eval

An Agent Skill is evaluated by running every test case with the skill and without it, then grading assertions, which are checkable statements about the output. The averages in a benchmark can hide important patterns, so once the numbers are computed, sort the results by how they behaved and act on each group.

| Pattern | What it suggests | What to do |
|---|---|---|
| Assertion passes in both configurations every time | The model manages this without the skill | Remove or replace the assertion |
| Assertion fails in both configurations every time | The assertion is broken, the test case is too hard, or the check targets the wrong thing | Fix it before the next iteration |
| Assertion passes with the skill and fails without it | The skill is clearly adding value here | Work out which instructions or scripts caused the difference |
| The same eval passes on some runs and fails on others | The eval is flaky, or the instructions are ambiguous | Add examples or more specific guidance |
| One eval uses far more time or tokens | A bottleneck inside that run | Read the execution transcript |

An always-passing assertion does harm beyond being uninformative: it raises the with-skill pass rate without showing anything the skill contributed. A broken assertion is one that asks for something the model cannot do.

Inconsistency appears in the benchmark as a high `stddev` (standard deviation), a figure that is meaningful only when each eval has been run multiple times. Flaky means sensitive to model randomness. For outliers, an eval that runs 3x longer than the rest is a typical case, and its execution transcript is the full log of what the model did during the run.